A developer who wants to know why a Claude API application feels slow can learn a good deal before spending any money. Existing timing logs and the code itself can both be examined without an API charge. Only the third option, executing tasks against the API and timing them, incurs a bill; this is called a timed baseline run. Ranked by cost, the three ways to find where the time goes are the logs, then the code, then the baseline run.